**Questions and answers about Claude API exceptions**

*Can my code check whether an error message contains "rate limit"?*

It should not. The Anthropic SDKs raise typed exceptions, meaning that each HTTP status code returned by the Claude API has its own exception class. Always test the class of the error instead of matching strings in its message.

*Is one catch-all clause enough?*

A single broad clause throws away what the SDK already determined about the failure. The SDK defines a distinct class per status so that code can treat categories differently. Write one clause for each category that needs its own handling. The main split is between retryable failures (429, any status of 500 or above, and network errors) and non-retryable 4xx responses. A 429 caused by a monthly spend cap is not retryable.

*In what order do the clauses go?*

Put the most specific subclass first and the base class last. This holds whether the language calls the clause `catch`, `except` or `rescue`.

*Does every SDK work this way?*

Python, TypeScript, Ruby, Java, C# and PHP share the chain shape. Go and Rust do not. The Go SDK returns a single `*anthropic.Error` for all non-2xx responses, which code unwraps with `errors.As` before branching on `StatusCode`.

*What are the base classes in Python and TypeScript?*

`APIError` is a base class in both, written `anthropic.APIError` in Python and `Anthropic.APIError` in TypeScript. `APIStatusError` is available in Python only, so a TypeScript handler has no such class to test against and uses `APIError` for its broad case.